The fake customer messages that Leila, a product manager, wrote for her chatbot read like polished memos, and her fake policy pages are two lines long. She suspects neither resembles real traffic.

The Claude Cookbook recipe "Generate synthetic test data for your prompt template" (Python, Claude API) has Claude think about realism before writing. In `<planning>` tags, Claude is asked to summarize the prompt template's goal. For each variable, meaning each `{{NAME}}` placeholder, it considers who would supply the value in production and what length, format and tone fit.

In the recipe's sample run with `claude-sonnet-5-5` on an Acme Corporation support-bot template, the plan treated `DOCUMENTS` as company-supplied policy text of several hundred words in a neutral, professional tone. It treated `QUESTION` as a casual message of one to a few sentences typed by a customer. Leila can print the plan for her own template and check its assumptions.